`deniedMcpServers` is the list to use in Claude Code when you want to block particular claude.ai connectors instead of all of them. Add the connectors to the list, and Claude Code blocks them among the ones it fetches from claude.ai itself. The `/mcp` command offers a lighter option: it can toggle any connector that Claude Code fetches on or off, although that choice applies only to the current project.